Harassment, PII, spam and profanity rules scoped by surface appear in the Claude Cookbook content moderation notebook's domain for community comments and reviews, named `ugc`. Counterfeit signals, medical claims, off-platform payment, and rules by seller tier or region belong to its third-party marketplace domain, `product_listings`. With `ad_creatives`, that makes three domains on one pipeline. Their policies were made up to demonstrate the approach and are not suitable as compliance guidance.